**When `strictKnownMarketplaces` and `blockedMarketplaces` are checked**

Claude Code applies the managed allowlist `strictKnownMarketplaces` and the blocklist `blockedMarketplaces` at two points. The first comes before anything downloads: when a user adds a marketplace (a plugin catalog) and on each install, update, refresh, and auto-update. The second comes at session start, when installed marketplace plugins are checked again. If a list keeps an installed plugin from loading, `/plugin` reports an error such as one of these:

```
Marketplace "<name>" is not in the allowed marketplace list
Marketplace "<name>" is blocked by enterprise policy
```